**What values do the memory list filters accept? Code review question.**

*A pull request lists Claude Managed Agents memories with `depth=2` and `path_prefix=proj`. Should I approve it?*

Send it back, because both values break the rules that arrived with the `agent-memory-2026-07-22` beta header on July 2, 2026. For `GET /v1/memory_stores/{memory_store_id}/memories`, that header limited `depth` to `0`, `1`, or no value at all, and anything else returned a `400` error. It also required `path_prefix` to end in `/` and matched it against whole path segments, so substring matching was gone. A conforming request looks like this:

```
GET /v1/memory_stores/{memory_store_id}/memories?depth=1&path_prefix=projects/
```

Falling back to `managed-agents-2026-04-01` was only a short reprieve, since that older header was scheduled to adopt the same list behavior on July 22, 2026.